**Q: We don't run our own infrastructure for Claude Tag, it's all hosted by Anthropic. A thread is sitting on "Still waiting for available capacity". As the admin, is there a setting I should be changing?**

There is nothing for you to change. On an Anthropic-hosted environment, this message means that capacity is temporarily busy or that the session is taking longer than usual to start. Wait, and the session normally starts on its own. You will also be told if it doesn't: when the session never starts, Claude posts a "Session failed to start" message in the thread instead. A self-hosted environment is a different case, because there the message means no runner has claimed the session yet.